The OAuth app registration for a fleet-maintenance tool's MCP server came with a client secret, and its setup notes say to send that secret in the request body. A developer copying an example with `{ "type": "none" }` into her Claude Managed Agents vault credential can't see where the secret belongs.

It goes in `refresh.token_endpoint_auth` of the `mcp_oauth` credential. This field is a discriminated union: `type` selects the shape.

| `type` | Shape | Client |
|---|---|---|
| `"none"` | `{type: "none"}` | Public, no secret |
| `"client_secret_basic"` | `{type: "client_secret_basic", client_secret: "..."}` | Confidential, secret via HTTP Basic auth |
| `"client_secret_post"` | `{type: "client_secret_post", client_secret: "..."}` | Confidential, secret in the request body |

Her client is confidential and body-based, so she writes:

```json
"token_endpoint_auth": { "type": "client_secret_post", "client_secret": "..." }
```

`client_secret` is write-only and is never returned in API responses.